During his first week on a university's systems team, a new technician saw a label with a number and a letter next to the desktop app's name in a feature announcement and couldn't tell whether it described the university's setup.

The label was "3P," short for third-party. Claude Desktop on third-party (3P) sends model inference through a provider that the organization configures. To know whether the announcement applied, he had to find out whether the university runs Claude Desktop that way. The announcement in question was Anthropic's Sep 10, 2026 changelog entry on session retention, which was available for organizations running Claude Desktop on third-party (3P). It lets admins have idle chat, Cowork and Code sessions permanently deleted from people's devices after a chosen number of days, with one setting per kind of session.